**`token_lifetime_seconds` on `anthropic_federation_rule`**

`token_lifetime_seconds` is an optional number argument of `anthropic_federation_rule` in the public beta Anthropic Terraform provider. It sets the lifetime, in seconds, of access tokens minted via the federation rule. It accepts 60 to 86400 and defaults to 3600 (1 hour). Minted tokens are capped at `max(60, min(this value, 2 × remaining assertion validity))` seconds. Removing the argument from the configuration keeps the current value.

```terraform
token_lifetime_seconds = 3600
```